**`page` and `next_page` on `GET /v1/organizations/rate_limits`**

`page` is the optional query parameter that continues a truncated listing of organization rate limits in the Claude API. Its value is the opaque cursor found in the previous response's `next_page` field. Truncation happens when the `limit` parameter cuts the result short. A `next_page` of `null` means that no entries remain beyond the current response.

```
GET /v1/organizations/rate_limits?limit=2&page=<next_page value>
```